**Avoiding an empty pane in Claude Code**

A changes pane that opens by itself never greets the person with `No changes this session` or `Diff unavailable`. The reason is a fetch made beforehand: opening requires that it succeed and list at least one file, and that the person left the pane untouched, neither opening nor closing it, while it ran. A failed attempt is retried. An edit or shell command landing during the fetch brings a new ask as the fetch finishes; without one, the retry waits for the next to land. This logic lives in Claude Code's `diff` mod.